"Authorization with the MCP server failed" in Claude can trace back to a `401` from a host that received the request with no credentials attached. The credential went missing in transit: as standard HTTP client security behavior dictates, Claude removes the `Authorization` header when it is sent on to another host. The trigger is a registered connector URL that responds with a `301`, `302`, `307`, or `308` redirect to a different host.